**The `resume=fork.session_id` pattern (Claude Agent SDK, Python)**

`resume=fork.session_id` in `ClaudeAgentOptions` continues a session created by `fork_session()`, a function available from `claude-agent-sdk` v0.1.51. The options go to `query()`, and the answer is read from `msg.result` once a `ResultMessage` arrives.

```python
resume_opts = ClaudeAgentOptions(
    model=MODEL,
    cwd=DEMO_DIR,
    max_turns=1,
    allowed_tools=[],
    setting_sources=[],
    permission_mode="default",
    resume=fork.session_id,
)
async for msg in query(
    prompt="Those were okay. Give me three more names, but punnier.",
    options=resume_opts,
):
    if isinstance(msg, ResultMessage):
        print(msg.result)
```

`MODEL` holds the model name (`"claude-haiku-5-5"` in the Claude Cookbook demo), `DEMO_DIR` is the project directory, and `fork` is the value returned by the fork call.